Several lab members drafting one write-up simultaneously, commenting on it, and requesting revisions from Claude is possible once each has edit access to a shared doc. For Claude Science results, begin by having Claude turn the results into a doc, open what it makes, and invite colleagues with **Share**. The feature providing this joint editing is Claude Docs.